A tour operator is tidying its bucket names, and the itinerary-planning agent's storage is next. The platform engineer worries that hundreds of brochures uploaded earlier will vanish from the agent's reach, and starts drafting a script to upload them all again.

The script isn't needed for reading them. The agent runs on a self-hosted Claude Managed Agents server whose Files API, in preview, keeps file contents in a file store, here a bucket. After a change of store, existing files stay where they were first saved, and the server can still read an earlier bucket as long as it has access to it.

So the engineer names the new bucket as the store, leaves the old one in place, and doesn't revoke the server's access to it. This holds for buckets only: files in an earlier directory store return a `500` error until the server is changed back.